# A printable guide and an icon hold up a plugin

Dario teaches bookkeeping and packaged his templates as a plugin. He added a PDF user guide, an `.ico` icon and a zip of sample ledgers. Validation in the developer portal for the Claude plugin directory reported **Files or downloads the validator couldn’t inspect**, which means the version is held for a reviewer.

The file checks cover everything in the plugin folder, documents and images included. The accepted kinds are text files (SVG counts as text), complete PNG, JPEG, GIF and WebP images, and font files. Any other binary file is held, such as an `.ico`, `.pdf` or `.zip` file or a compiled executable.

To avoid the hold, Dario rewrites the guide as a Markdown text file, replaces the icon with a PNG or SVG, and commits the sample ledgers as plain text files instead of an archive.